**How to Check Your Position Before Contributing to claude-tag-plugins**

The claude-tag-plugins GitHub repository is owned and managed by Anthropic, PBC, according to its Individual Contributor License Agreement (CLA) v2.2. These steps match the representations that the CLA asks you to make.

1. **Sign the CLA.** Anthropic must hold a signed copy from each Contributor so that the intellectual property license granted with Contributions is clear.

2. **Confirm that you can grant the license.** In Section 4 you represent that you are legally entitled to do so.

3. **Settle any employer rights.** This step applies if your employer has rights to intellectual property you create that includes your Contributions. You then represent one of the following: you have permission to contribute on the employer's behalf, the employer has waived those rights for your Contributions, or the employer has executed a separate Corporate CLA with Anthropic.

4. **Check authorship.** Section 5 has you represent that every Contribution is your original creation. For work submitted on behalf of others, follow section 7.

5. **Disclose restrictions.** Include complete details of any third-party license or other restriction that is associated with any part of your Contribution and that you are personally aware of. Related patents and trademarks are named as examples.

6. **Label anything you want excluded.** The CLA counts any electronic, verbal, or written communication to Anthropic or its representatives as "submitted." That includes mailing lists, source code control systems, and issue trackers managed by or on behalf of Anthropic to discuss and improve the Work, which is the CLA's term for products Anthropic owns or manages. To keep a communication out, mark it conspicuously, or otherwise designate it in writing, as "Not a Contribution."